A trainee estimator has three different times for the same milling operation: one from the planning record, one from finished jobs and one calculated from the model. He does not know which to price from.

The hours ladder in the `quote-build` skill of Anthropic's Claude for Manufacturing plugin settles this per operation. It ranks sources of machine hours in four rungs, best first:

1. Routing
2. Closed-job actuals
3. Geometry-derived
4. First principles

The highest rung that exists for an operation is its basis. Every other rung that exists is shown beside it as a cross-check. If all three of the trainee's figures qualify for their rungs, the routing is the basis, and the closed-job actuals and the geometry-derived hours appear next to it on the internal sheet.